A dental-supply wholesaler turns emailed orders into line items. Its old code told the model not to reason, and a second agent used `"between_tools"` as its thinking type. Pointing both at Claude Sonnet 5.6 produced nothing but 400 errors.

Claude Sonnet 5.6 always runs adaptive thinking. A thinking type of `"disabled"` or `"between_tools"` is refused with a 400 error whichever effort level is set. Effort, set in `output_config.effort`, is the main control over how much this model thinks and what a request costs. For code that previously ran with thinking off, the migration is to delete the `thinking` field (`Thinking` in C# and Go) and start at `low` effort:

```python
response = client.messages.create(
    model="claude-sonnet-5-6",
    max_tokens=4096,
    messages=[{"role": "user", "content": "List the items and quantities in this order: ..."}],
    output_config={"effort": "low"},
)
```